A language-tutoring app re-enables its text box as soon as it sees the first idle status after a student taps "That's enough". Now and then the box unlocks while the tutor agent is still waiting on the app for something.

After sending `user.interrupt` to a Claude Managed Agents session, the client should keep reading the event stream until the session is truly done. An idle status alone does not prove that. An idle whose `stop_reason.type` is `requires_action` means the agent is waiting on a client-side event, such as a tool confirmation or a custom tool result. The TypeScript loop therefore exits on only two conditions:

```ts
for await (const event of stream) {
  if (event.type === 'session.status_terminated') break
  if (
    event.type === 'session.status_idle' &&
    event.stop_reason.type !== 'requires_action'
  ) break
}
```

The text box unlocks after this loop ends.